Six tools on Hana's ticket-sales server each repeat the same web address, headers and timeout. Changing one setting means editing six places, and she wants it defined once.

The mcp-builder skill in anthropics/skills has a Node/TypeScript MCP server guide, limited to projects already on v1 of `@modelcontextprotocol/sdk`, that says to extract common functionality into reusable functions. Its example is a generic request helper built on axios:

```typescript
async function makeApiRequest<T>(
  endpoint: string,
  method: "GET" | "POST" | "PUT" | "DELETE" = "GET",
  data?: any,
  params?: any
): Promise<T> {
  try {
    const response = await axios({
      method,
      url: `${API_BASE_URL}/${endpoint}`,
      data,
      params,
      timeout: 30000,
      headers: {
        "Content-Type": "application/json",
        "Accept": "application/json"
      }
    });
    return response.data;
  } catch (error) {
    throw error;
  }
}
```

`makeApiRequest` accepts GET, POST, PUT or DELETE and defaults to GET. It appends the endpoint to `API_BASE_URL`, the service's base address, sets `timeout: 30000`, sends JSON headers and returns `response.data`. Errors are rethrown, so each calling tool handles them.